# How to send a tool-enabled sampling request from an MCP server

These steps apply to Model Context Protocol (MCP) version `2026-07-28`. Sampling, in which a server asks the client's LLM for a generation, is deprecated in that version, and new implementations SHOULD NOT adopt it. Use the steps when maintaining a server that already depends on it.

**1. Check the client's capabilities.** Confirm that the client declared `sampling.tools`. If it did not, the server MUST NOT send a request that carries tools.

**2. Describe each tool.** Give every entry in `tools` three fields: `name`, `description` and `inputSchema`. The schema lists the input properties and which of them are required.

**3. Build the request.** Put the messages and tools in `params`. Adding `toolChoice`, an object with a `mode` field, is optional.

```json
{
  "method": "sampling/createMessage",
  "params": {
    "messages": [
      {
        "role": "user",
        "content": {
          "type": "text",
          "text": "What's the weather like in Paris and London?"
        }
      }
    ],
    "tools": [
      {
        "name": "get_weather",
        "description": "Get current weather for a city",
        "inputSchema": {
          "type": "object",
          "properties": {
            "city": { "type": "string", "description": "City name" }
          },
          "required": ["city"]
        }
      }
    ],
    "toolChoice": { "mode": "auto" },
    "maxTokens": 1000
  }
}
```

**4. Deliver it.** Return the request to the client within the `inputRequests` of an `InputRequiredResult`, in reply to the client request that the server is handling.

**5. Collect the answer.** Expect the client to retry its request, for example a `tools/call`. The LLM's result is in the `inputResponses` of that retry.